**Can I test a Claude Code plugin locally before handing it to my teammates?**

Start a session with the plugin's folder by passing the `--plugin-dir` flag. For a plugin in a folder called `svg-splitter-review`, run:

```
claude --plugin-dir ./svg-splitter-review
```

That lets you try the packaged components before sharing them. If you built the plugin by copying pieces out of your `.claude` directory, expect each hook to run twice for now. This continues until you delete the originals from `.claude` and remove the `hooks` object from `settings.json`, which you should do once the plugin works.